Layout tweaks to a watchOS hydration reminder happen dozens of times an hour, and its developer would like to see Claude's replies on the simulated watch without reaching for real hardware. The keyless setup he plans to ship won't serve him there. That setup is App Attest, where Apple's service vouches for the installation, and the Simulator is unable to perform it.

In Claude for Foundation Models, the beta Swift package for Apple's OS 27 betas, the answer is one credential per environment:

```swift
// While iterating in the Simulator
ClaudeLanguageModel(name: .sonnet5, auth: .apiKey("YOUR_API_KEY"))

// When running on a physical device
ClaudeLanguageModel(name: .sonnet5, auth: .appAttest(clientID: "clid_..."))
```

The key is a Developer API key scoped to one workspace, obtained from the Claude Console. It belongs in development builds alone, since a key left in a released app can be extracted and used at his expense.